An administrator working in a shell can view an Anthropic organization's consumption and its spending without leaving the terminal. The Claude Admin API, which manages the organization rather than sending messages, exposes this data in beta at two REST paths: `/v1/organizations/analytics/usage` for usage and `/v1/organizations/analytics/cost` for cost. In the `ant` CLI, the first path is reached with `ant beta:organization:analytics:usage list` and the second with `ant beta:organization:analytics:cost list`.